A legal operations manager has spent a year getting every launch memo into one house layout. Before her team adopts an AI reviewer, she asks whether its memos will follow that layout and carry the right label at the top.

Step 5, "Assemble the review," of the launch-review skill covers both. The skill belongs to the product-legal plugin in Anthropic's claude-for-legal GitHub repository. It tells Claude to format the memo according to the "Launch review process → output format" part of the config file at `~/.claude/plugins/config/claude-for-legal/product-legal/CLAUDE.md`, so her house format is what gets used when it is recorded there.

Claude is also told to prepend the work-product header found in that file's `## Outputs` section. The header is not the same for everyone: it differs by the user's role, which the config records under `## Who's using this`. A default template applies only when no house format is specified.